Priya leads a small engineering team and tries to avoid building daily habits around features that are still in testing. Her developers want to use Claude Code from the Claude Desktop app on their own servers, and she needs to know whether that option has reached full release.

Anthropic's changelog on claude.com answers her question. It announced that SSH sessions in the Code tab of Claude Desktop are now generally available. An SSH session is one in which Claude Code runs on a remote machine that the user manages. The changelog entry lists the surface as Desktop and the department as Engineering.

Priya can tell her team that the feature is found in Claude Desktop's Code tab, and that it is offered on the Pro, Max, Ultra, Team, and Enterprise plans.